Every month, someone at a regional grocery cooperative opens claude.ai settings and retypes the names of the company's access roles into an internal wiki. The wiki drifts out of date, and the cooperative's one developer wants a job that regenerates the page.

The Claude Enterprise Admin API returns that catalog. `GET /v1/organizations/rbac_roles` lists the organization's custom roles and requires the `read:members` scope on an Enterprise Admin API key. Each entry has the type `rbac_role` and carries `id`, `display_name`, `created_at` and `updated_at`, enough for a wiki table with a last-updated column. With the Python SDK:

```python
client = anthropic.Anthropic()

for role in client.beta.organization.rbac_roles.list(limit=20):
    print(f"{role.id}: {role.display_name}")
```

The endpoint only reads, and it is not available to Claude Console organizations. For a role provisioned by Anthropic, `display_name` can differ from the label in claude.ai.